A 200-character preview of a reply needs a string to slice, but a Claude Messages API response delivers its content as blocks. Python code should select by block type, taking the first block where `type == "text"`, and have a default ready if there is none. The built-in `next`, given a filtering generator and `""` as the fallback, does both in one expression, so the slice always has a string to work on.

```python
import anthropic

client = anthropic.Anthropic()

response = client.messages.create(
    model="claude-opus-5-6",
    max_tokens=16000,
    messages=[{
        "role": "user",
        "content": [{"type": "text", "text": "Explain what a payment schedule is."}],
    }],
)
answer = next((b.text for b in response.content if b.type == "text"), "")
print(f"A: {answer[:200]}")
```